**Q: When the Claude Code CLI connects to VS Code, doesn't Claude get every tool on that IDE server?**

No. The Claude Code VS Code extension runs a local MCP server named `ide`, and only two of its tools are visible to the model. The CLI filters out the rest before the tool list reaches Claude. Hooks see the two under these names:

- `mcp__ide__getDiagnostics` is read-only. It returns language-server diagnostics, meaning the errors and warnings in VS Code's Problems panel, and it can optionally be scoped to one file.
- `mcp__ide__executeCode` is not read-only. It runs Python code in the active Jupyter notebook's kernel, and you confirm each run before anything executes.